**Q: I'm new to the Claude Console and can't find anywhere to enable Enterprise Frontier Safeguards. How do we get it?**

Enterprise Frontier Safeguards (EFS), the beta Zero Data Retention offering for eligible organizations using Claude's most capable models, takes three steps:

1. Open the Programs page in the Claude Console (https://platform.claude.com/settings/programs). If **Enterprise Frontier Safeguards** isn't listed, apply for it.
2. Wait for Anthropic to confirm that your organization is eligible. An Organization Admin then accepts the terms from that Programs page.
3. Follow the EFS setup guide for your platform.

Two platforms use other routes. Access on Claude Models on Google Cloud (Google managed) comes through your Anthropic account team, and access on Amazon Bedrock comes through AWS.